`managed-agents-onboard` and `managed-agents-secure` are the `claude-api` Agent Skill's subcommands for Claude Managed Agents (beta), Anthropic's hosted surface for stateful agents.

```text
/claude-api managed-agents-onboard
/claude-api managed-agents-secure
```

Onboarding is an interview-driven walkthrough that sets up a new Managed Agent. The secure subcommand, found in the skill bundled with Claude Code, checks an agent's settings against the "Secure your Managed Agents deployment" guide and is read-only.